An animation studio's render farm queue is reachable by Claude through a Kubernetes cluster. The developer holding a renewed certificate and key is about to hunt for a running pod and push the files into it.

A Helm install of a Claude Enterprise MCP tunnel takes your own server certificate from a Secret: `tunnel-tls`, the one that `serverCertSecret` names. That Secret is what gets updated. From the directory that holds the new `tls.crt` and `tls.key`, run:

```bash
kubectl -n mcp-tunnel create secret generic tunnel-tls \
  --from-file=tls.crt --from-file=tls.key --dry-run=client -o yaml |
  kubectl -n mcp-tunnel patch secret tunnel-tls --patch-file /dev/stdin
```

The first half renders the Secret as YAML from the two files, and the second half patches the existing Secret with it. An install with another name uses that name where `mcp-tunnel` appears. Check the certificate before writing it, and do this for each install.